A developer of a lesson-plan building agent assumes that a gentle reminder to ask a stronger model will be filed away and acted on later, at the right moment. The agent uses the advisor tool, a beta feature of the Claude Messages API (header `advisor-tool-2026-03-01`) in which an executor model consults an advisor model mid-generation.

Anthropic's tests of this reminder, a nudge sent as a user message at turn 2, point to a prompt reaction. Most nudged attempts called the advisor immediately: 74 percent on Sonnet executors and 98 percent on Claude Haiku 4.5 executors.

The developer should therefore expect the call to come right at the nudge in most runs and choose that turn deliberately. An early call can come before the executor has gathered context and displace a better-timed one, so measure when the executor first calls unprompted. If it reliably starts at turn N, place the nudge after turn N.